The bootstrap script for the "Agents that remember" workshop, `scripts/bootstrap.sh`, is idempotent. On a repeat run it skips downloading the preview `ant` CLI when `./ant` is already present, and it finds the agent and environment by name and reuses them. New history sessions are the only additions. Should the script fail, its underlying commands are in the same file and can be run one at a time.